**Q: We have a big pile of deal documents and keep asking questions about them. Does Anthropic have a sample that processes the pile up front?**

Managed Agents: Knowledge Wiki, in Anthropic's claude-quickstarts repository, is that kind of sample. It is a deal-room knowledge wiki built with Claude Managed Agents. The project distills a document corpus once into a versioned knowledge wiki held in a memory store. The distillation happens in one dynamic workflow run that extracts, resolves and consolidates. For its worked example, the quickstart uses a real M&A (mergers and acquisitions) data room, fetched from public SEC EDGAR filings.